**Meeting `type: 8` and the `recurrence` object**

In the Zoom REST API, `type: 8` marks a meeting as recurring with a fixed time. It is posted to `/v2/users/me/meetings` together with a `recurrence` object, which has its own `type` field: 1 for daily and 2 for weekly. The `repeat_interval` field sets the frequency, so a daily meeting with `repeat_interval: 1` happens every day. These fields appear in the daily example from the Meeting Automation guide of the partner-built Zoom plugin for Claude:

```javascript
type: 8,  // Recurring with fixed time
recurrence: {
  type: 1,  // Daily
  repeat_interval: 1,  // Every day
  end_times: 90  // 90 occurrences
}
```